**Does the MCP Inspector show a tool's output, or only pass/fail?**

Before I bother setting it up for my Python MCP server, I want to know whether I can read what a tool returned.

**Answer:** You can read it. After a tool runs, the MCP Inspector displays the result, including any returned content or success messages. The Claude Academy course "Building with the Claude API" has an example server with a document-reading tool named `read_doc_contents`. Entering the document ID "deposition.md" and running the tool shows "Success" along with the document's text. That example is pictured in version 1 of the inspector, where the button is "Run Tool"; in version 2, which `mcp dev` in the Python MCP SDK now starts, it is "Execute Tool".